Tomasz trains field technicians at a telecom company on the Claude Enterprise plan. He built a troubleshooting workflow for Claude and wants the whole technician group to have it. The group exists in his organization, yet it doesn't appear among the recipients he can choose, and he is about to type forty email addresses instead.

His workflow is a skill, a package of specialized knowledge and procedures for Claude. Sharing a skill with a group is available on Enterprise plans only and requires the Share with groups toggle. For a particular group to appear, an organization owner must turn on that group's "Share resources with this group" visibility setting. When an expected group is missing, the step for Tomasz is to contact his organization owner and ask for that setting.